Output that works but looks generic and off-brand is what a team gets when it starts using Claude Design too early. The missing piece is the organization's design system, which keeps each project true to the brand, its typography, its color palette, and its component patterns. An admin on a Team or Enterprise plan should have an experienced designer build that system before opening access widely, since no other preparation for the rollout matters more.